**Q: I used the Claude Science desktop app for months. Where do I download the newest version for my new laptop?**

There is no new version to download. The standalone Claude Science desktop app has closed, and Claude Science has moved into Claude itself, where you turn it on. It is in beta and available on Pro, Max, Ultra, Team and Enterprise plans. Once enabled, it works in chat on the web, desktop and mobile.

Since you used the old app, you can bring your earlier work over. Go to claude.ai/move-claude-science to add that work to Claude.